Each morning Nadia, an IT administrator at a school district, skims the logs of overnight jobs. For an automated code review, she needs to tell a finished run from one that hit its limit and stopped.

The Scheduled Repository Reviewer recipe in the Claude Agent SDK cookbook (anthropics/claude-cookbooks) pairs a typed failure path with greppable output. The `VERDICT:` line prints from the structured reply's own field. The completion line prints only after verified success.

Runs are bounded by `max_turns` and `max_budget_usd`, which cap turns and spend. A narrow `ResultError` catch makes a bound-exceeded run exit non-zero with this marker:

```
REVIEW-RUN-INCOMPLETE
```

Nadia can search her logs for that text or check the exit status. The recipe's notebook is `scheduled_repository_reviewer.ipynb`, and its companion script is `scheduled_review.py`.